**What Claude's output looks like when the prompt says nothing about style**

A request to the Claude API that gives no style instructions gets the model's defaults, and those defaults changed with Claude's latest models. Compared with earlier models, the latest ones are more direct: a progress report states facts instead of celebrating the model's own work. The language is slightly more fluent and colloquial and sounds less like a machine. The models are also less verbose and might leave out detailed summaries for efficiency unless the prompt asks for them.

That brevity is visible in tool use, where Claude calls a tool and then continues working. Claude might go directly from one tool call to its next action with no recap in words. One sentence in the prompt gives more visibility into the work:

```text
After completing a task that involves tool use, provide a quick summary of the work you've done.
```

Mathematics has its own default. The latest models write expressions, equations and technical explanations in LaTeX, a markup notation for math. An application that prefers plain text has to request it in the prompt.

Some models depart from the communication defaults, so each model's prompting guide is worth checking. Claude Opus 5 can write long user-facing responses by default. Turning down the effort setting does not reliably shorten them, and an explicit instruction to be concise is the fix. Claude Fable 5.1 leans the other way and tends to write few progress updates during long tool-calling turns. On that model, first delete any instruction that holds updates back, then ask for updates explicitly. Claude Fable 5.2 sometimes writes few updates during long runs of tool calls, and the remedy there is to ask for regular updates.